**How would Claude know a drawing or job involves export-controlled material? What is it looking for?**

The `supplier-quote-request` skill in the Claude for Manufacturing plugin describes four ways restricted data shows up:

- An ITAR or EAR marking in the drawing's title block or border.
- A distribution statement, or the words "export controlled", in a document header.
- A customer program known to be defence, space or controlled. This is captured in `## Plant context` during `onboarding`, the plugin's setup skill.
- A supplier who is not on the plant's cleared list for that program.

Two of these signs come from the documents themselves, and two come from what is known about the program and the supplier. Restricted data is a hard stop in this skill, blocking before the package is assembled.